Validation of `initial_events`, the events passed when creating a session in Claude Managed Agents (beta), is all-or-nothing. If any single event fails validation, the API rejects the whole create request and no session is created. For example, a list of five `user.message` events in which only the last is invalid produces no session at all.